# Design note: controls that decide whether a Claude Code mod loads

A mod is a plugin that runs code inside Claude Code. Three existing controls act on whether a mod is present in a session, each at a different moment.

**At install time: plugin restrictions.** Since a mod is a kind of plugin, the settings that limit what users can install apply to it directly. `strictKnownMarketplaces` is one example, and it determines whether the mod can be installed at all. The result is a smaller set of mods. Those that pass the restriction are still able to make network requests through `$.http.fetch`.

**At session start: the trust prompt.** When a user opens an interactive session in a directory they haven't trusted yet, Claude Code holds back every mod until the user has answered the trust prompt.

**On demand: safe mode.** Users' mods are off in a session started like this:

```bash
claude --safe-mode
```

That makes safe mode a quick test for whether a user's mod caused a problem. From v2.1.326 the organization's own mods stay on in safe mode, so on those versions the test rules out only the mods that count as users'.

**What these controls leave open.** Neither these three nor permission rules, hooks and network policy place a mod in a sandbox. After a mod has been installed, trusted and loaded, it runs as the user, with the same access to files, processes and the network that the user has. An administrator who allows a mod is granting that access.